**Q: Kind of nervous to try `ant apply`. Does it start changing my Claude resources the second I hit enter?**

It shows you a plan first. You describe each resource in a file in your repository, run the command, and approve the plan it prints:

```bash
ant apply
```

The command came with version 1.30.0 of the `ant` CLI on September 3, 2026. It creates and updates five kinds of resources from those files: agents, environments, skills, memory stores, and deployments. This is the resources-as-code approach, where the repository holds the definitions. Read the plan before approving, and commit the `claude-lock.json` lockfile that the command writes so later runs update the same resources.